**Q: My call to `client.messages.create()` in the Anthropic TypeScript SDK fails instantly with an `AnthropicError` once I set `max_tokens` to 30,000. Nothing seems to reach the API. Why?**

The request never leaves your machine. Before sending a non-streaming Messages request, the Anthropic TypeScript SDK estimates from `max_tokens` how long the call could take. Any value greater than 21,333 produces an estimate of more than 10 minutes. At that point the SDK throws an `AnthropicError` and doesn't send the request.

Your 30,000 is above that threshold. Note that `AnthropicError` is the parent class of `APIError`, so an error handler that checks only for `APIError` won't match this failure. You can avoid the error by streaming the response, which is the recommended fix, by using 21,333 or less, or by setting a `timeout`.